**Q: Where does nda-review get its GREEN/YELLOW/RED criteria?**

They come from the team's own configuration file. Before triaging anything, the nda-review skill in the commercial-legal plugin of Anthropic's claude-for-legal repository has Claude read this file:

```
~/.claude/plugins/config/claude-for-legal/commercial-legal/CLAUDE.md
```

Inside it, Claude goes to `## Playbook`, then to the side that matches the deal (sales-side or purchasing-side), then to `NDA triage positions`. Those positions are authoritative for what makes a non-disclosure agreement (NDA) GREEN, YELLOW or RED for that particular team on that particular side.